`com.anthropic:anthropic-java` is not enough by itself for Claude Models on Google Cloud (Anthropic managed). A Java build also declares `com.anthropic:anthropic-java-google-cloud`, and the two artifacts are kept at the same latest version. With both in place, `GoogleCloudBackend` from `com.anthropic.googlecloud.backends` goes into the client builder:

```java
var client = AnthropicOkHttpClient.builder()
    .backend(GoogleCloudBackend.fromEnv())
    .build();
```

The result is a client, in beta, for the Claude API that Anthropic operates and that is reached through a Google Cloud project.